Claude Tag is the Claude app that works in Slack channels, and it reads a connected Slack workspace with the same visibility a workspace member has. It reads and posts in the channels it has been added to. A private channel becomes readable only after someone in that channel invites Claude. Private channels are never searched.